**Two onboarding problems, one offer in regulatory-legal**

New users of a plugin may not know what to do first (the cold-start problem) and may not know what the plugin can do (the value-proposition problem). One offer is meant to address both: after the config is written, Claude is directed to propose a specific list of the plugin's strongest tasks, tailored rather than generic. There is an exception for users who named a concrete first task while being interviewed, and for them the step is dropped. These instructions come from `/regulatory-legal:cold-start-interview` in Anthropic's claude-for-legal repository.